**Q: Our reviewers have biostatistics backgrounds. Will reports from the Clinical Trial Forecast skill use ordinary trade terms like MMRM without stopping to explain them, as I'm hoping?**

Yes. The style guide of Anthropic's Clinical Trial Forecast skill tells Claude to write for a reader with a pharma development or biostatistics background. Standard terms of the trade need no explanation and should be used. The guide names these: responder difference in percentage points, non-responder imputation, estimand, co-primary, alpha allocation, attenuation, winner's curse, mixture prior, conditional power, Monte Carlo interval, MMRM, retrieved-dropout imputation and tipping-point analysis. What may not appear is the model's own private vocabulary. An abbreviation is still defined once, in place, the first time it appears.